# Permissions and comments in the Google Drive API v3

The google-drive-api skill in Anthropic's claude-tag-plugins repository documents two families of endpoints beneath `/files/{fileId}` that support collaboration: permissions and comments.

A permission pairs a `type` with a `role`. The four types are `user`, `group`, `domain` and `anyone`. The six roles are `owner`, `organizer`, `fileOrganizer`, `writer`, `commenter` and `reader`. A new permission is created by `POST /files/{fileId}/permissions` with a body shaped as `{type, role, emailAddress | domain}`, and the call accepts `sendNotificationEmail`, `emailMessage`, `transferOwnership`, `moveToNewOwnersRoot` and `supportsAllDrives`. An existing permission lives at `/files/{fileId}/permissions/{permissionId}`, where `GET` reads it, `PATCH` with `{role}` changes its role and `DELETE` revokes it.

Two rules constrain these values. An `expirationTime`, written in RFC 3339 format, can be set on `user` or `group` permissions whose role is anything other than `owner`, and the `removeExpiration` param clears it. A transfer of ownership needs `transferOwnership=true` and `role=owner` together.

Comments are created by `POST /files/{fileId}/comments` with `{"content": "..."}`. Adding `anchor` or `quotedFileContent` makes an anchored comment. Replies are posted to `/files/{fileId}/comments/{commentId}/replies`, and the body determines the effect: `{"content": "..."}` adds a reply, `{"action": "resolve"}` resolves the comment and `{"action": "reopen"}` reopens it.

Comment endpoints have no default field set, so every call must carry an explicit `fields=` param, the selector that names the response fields to return. When listing with `GET /files/{fileId}/comments`, that selector must include comment subfields, for example `comments(id,content,author,resolved,replies)`. The list call also accepts `pageSize`, `pageToken`, `includeDeleted` and `startModifiedTime`.